**Troubleshooting: working out which agent did what (Claude Agent SDK for Python)**

*Several permission requests arrive in parallel and cannot be told apart.*
Read `tool_use_id` and `agent_id` from `ToolPermissionContext`, the context object for a permission request. Version 0.1.52 exposed both fields for distinguishing parallel requests.

*A hook fires, and the calling agent is unclear.*
The tool-lifecycle hook inputs `PreToolUseHookInput`, `PostToolUseHookInput` and `PostToolUseFailureHookInput` gained `agent_id` and `agent_type` in version 0.1.46.

*You need to see what a subagent said.*
Version 0.1.60 added `list_subagents()` and `get_subagent_messages()` for reading the transcripts of subagents spawned during a session.

*Subagent transcripts disappeared after a cleanup.*
Check for a call to `delete_session()`. Version 0.1.60 made it remove the sibling subagent transcript directory together with the session file, as the TypeScript SDK did.

*A turn ended and the reason is not obvious.*
Inspect `stop_reason` on `ResultMessage`, a field added in 0.1.46. For task-related events, the same release introduced the message subclasses `TaskStarted`, `TaskProgress` and `TaskNotification`, which allow type-safe handling.

*SDK traces and CLI traces are not connected.*
Distributed tracing arrived in 0.1.60, so confirm the version first. The SDK passed W3C trace context (`TRACEPARENT`/`TRACESTATE`) to the CLI subprocess when an OpenTelemetry span was active, so confirm next that a span is active. OpenTelemetry support is optional and is installed with this command:

```
pip install claude-agent-sdk[otel]
```